**Pre-merge checklist for changes to an eval case set**

Use this list when a pull request adds or edits cases in an eval for a Claude API application. A *case* is a test input, its *gold answer* is the expected result, and the *grader* decides whether the model's output passes.

- [ ] **Were generated cases repaired at their origin?** If a pipeline produced the cases and one of them is flawed, the flaw is a symptom of something upstream. A diff that edits or deletes that single row leaves its siblings, which carry the same bug, in the set. Ask for a change to the generator and a regenerated set instead: fix the generator, not the filter.

- [ ] **Do any answers depend on live facts?** Prices, dates, API responses and library versions change. For such cases, find out when the gold answers were last verified. Against an outdated key, a model that gives today's correct answer is marked wrong.

- [ ] **Is the label distribution known?** For a classification-style eval, count the cases per label to check class balance. Then compute the majority-class baseline, which is the score earned by always answering with the most common label, and make sure it is reported beside the model's scores.

- [ ] **Does each behavior have cases in both directions?** New cases of the kind "the agent searches when it should" need companions of the kind "the agent does not search when it shouldn't". With only the first kind in the set, an agent that searches on every input earns a perfect score.

Check the boxes against the actual case data and generator code rather than against the README.